Attribution lines in `prefix_diff.py` output locate an edit by path. The Python script diffs consecutive Claude API requests for preserved thinking (models such as Claude Fable 5.2). These three lines show a system prompt that gained a current-time stamp, a stripped reminder block, and dropped turns:

```text
system[0] changed at char 53: "... Be concise." -> "... Be concise. Current time: 2026-09-02T15:04:05Z."
messages[2] (user) content[1] (text) removed: {"text":"<reminder>Answer in one sentenc...
messages[1..2] removed (assistant, user)
```

Because these lines quote changed content, the output is not safe to share.